A podcast-transcript summarizer is being moved from an earlier Claude model to a Claude 4.7 model. The transcripts are unchanged, yet the developer sees noticeably higher token counts and suspects that her code is sending some text twice.

The tokenizer can account for the rise. A tokenizer encodes text into tokens, the smallest units that a language model processes. Claude 4.7 and later models, along with Claude Mythos Preview, use a newer one that yields approximately 30 percent more tokens for identical text than earlier Claude models do. As a rough illustration, a transcript that came to 10,000 tokens before would come to about 13,000. Since the 30 percent figure is approximate, she should run token counting with the new model to get exact numbers and revisit any size thresholds tuned on the old one.